UI Theme Designer, a plugin for coding agents in the Claude plugin marketplace, includes a skill for questions about the SAP Design System and SAP Fiori design tokens. That skill covers theme parameters and also component-level parameter usage, meaning how parameters are used in individual components. Its coverage spans UI5, UI5 Web Components, and Fundamental Styles.